Overwriting a memory does not clear its earlier text, because Claude Managed Agents memory stores (public beta) keep an immutable snapshot, a memory version, of each mutation. When a past snapshot holds a leaked secret, PII or data covered by a user-deletion request, redact it. For a secret, also delete the memory; credentials never belong in a store. Over HTTP the request is `POST /v1/memory_stores/{memory_store_id}/memory_versions/{version_id}/redact`, and the Python method is `memory_versions.redact`:

```python
client.beta.memory_stores.memory_versions.redact(
    version_id,
    memory_store_id=store.id,
)
```